Having installed a recent Bash through a package manager, a developer testing a photo-archive cleanup agent on a Mac is puzzled. The version reported from the agent's shell commands is 3.2, although his own terminal finds the newer build first.

Self-hosted workers for Claude Managed Agents (beta) don't look the shell up. The worker's `bash` tool runs `/bin/bash` directly, without consulting `PATH`, and on macOS that binary is the system Bash 3.2. Reordering `PATH` changes nothing. To see what the tool will use, check the exact path:

```bash
/bin/bash --version
```

The requirement covers all workers, both the `ant` CLI worker and the SDK workers: a Linux or macOS host with `/bin/bash` at that exact location. A Linux host that has Bash only in some other directory doesn't meet it. On the Mac, his cleanup scripts have to work under Bash 3.2.